**When no existing plugin fits the workflow**

Some workflows match nothing among the plugins already available. In that case the team can create its own, and the assembly is handled in collaboration with Claude Cowork: the required skills are gathered, the connectors that the workflow relies on are added, and everything is packaged to install easily into the user's Cowork instance. The outcome is a custom-built Cowork plugin.